A climbing gym chain wants to know which members are likely to cancel, with a chart for the monthly managers' meeting. The developer's first plan is to host a Python environment, install a modeling stack and let Claude send scripts to it.

That environment already exists in the Claude API's code execution tool, a sandboxed container on Anthropic's infrastructure. It runs Python 3.11. For data science, pandas, numpy, scipy, scikit-learn and statsmodels are pre-installed, so Claude can load check-in records and fit a model. For visualization, matplotlib and seaborn are there to draw the chart. To enable it, add this to `tools`:

```json
{
  "type": "code_execution_20260120",
  "name": "code_execution"
}
```

Prompts should stay within the pre-installed set, since the container has no internet access and cannot install other packages at runtime.